`/build-dashboard`, a slash command in Anthropic's Data Analyst plugin (anthropics/knowledge-work-plugins), has an illustrative workflow in the plugin's README. The user asks for a dashboard and pastes CSV data:

```
You: /build-dashboard Create a sales dashboard with monthly revenue, top products,
     and regional breakdown. Here's the data: [pastes CSV]
```

In the illustration, Claude generates a self-contained HTML file, includes interactive Chart.js visualizations, adds dropdown filters for region and time period, and opens the result in the browser for review.